Each search query from an agent on a self-hosted Claude Managed Agents server reaches the search service, even when the operator has allowed only a few sites or blocked some. Restricting sites doesn't hold queries back. This is a boundary of the web tool domain lists, `web_tools.allowed_domains` and `web_tools.blocked_domains`, which don't limit the queries that the `web_search` tool sends.